A network engineer moved the company's prompt checker from one URL path to another on the same host. His change-alert script compares the recorded address between saves, saw `https://hooks.example.com` both times, and stayed silent.

The script reads `inference_hooks_config_updated` activities from the Compliance API feed, `GET /v1/compliance/activities`, which log changes to Inference hooks, the feature that sends Claude prompts to the organization's endpoint. There, `webhook_url` shows only scheme and host, never the port, path or query.

He should alert on `webhook_url_changed` instead. It records whether the update changed the endpoint address, including a port, path or query that `webhook_url` does not show. The field is null or absent on the record written when Inference hooks was turned on, which sets `enabled` to false and changes no address, and on activities recorded before the field was set on every save.